**Q: Does unpausing a deployment just return an empty success, or can I check the result from the response?**

You get the deployment itself back. The beta Unpause Deployment endpoint of the Claude API (`POST /v1/deployments/{deployment_id}/unpause`) returns a `BetaManagedAgentsDeployment` object, which represents a Managed Agents deployment: an agent bound to its environment, credentials, initial events and optional schedule. Anthropic's sample 200 response includes these values:

```json
{
  "paused_reason": null,
  "status": "active",
  "type": "deployment"
}
```

That excerpt leaves out the other fields. In the sample, the unpaused deployment reports an `active` status and no pause reason, so `status` and `paused_reason` are the fields to read from the response when you want to see the deployment's state.